`organization_id` is the dimension of the Claude API's beta endpoint `GET /v1/organizations/analytics/usage` that serves a parent organization's report across its child organizations. It holds the UUID of the child organization that the usage belongs to. The field stays null unless `organization_id` is in `group_by[]`. A parent's report leaves out child organizations that have HIPAA readiness enabled.